**`additionalDirectories` and `add_dirs` in the Claude Agent SDK**

`additionalDirectories` (TypeScript) and `add_dirs` (Python) are the Claude Agent SDK options for adding paths that an agent's tools may reach outside the session's working directory, the one chosen with `cwd`. The grant is limited in scope: additional directories give file access, not configuration. The working directory is what Claude Code reads to determine which project's settings and hooks load.